One request can carry web search, bash, the text editor and code execution together. With the Anthropic Go SDK, web search pairs `OfWebSearchTool20260318` with `WebSearchTool20260318Param`, bash pairs `OfBashTool20250124` with `ToolBash20250124Param`, the text editor pairs `OfTextEditor20250728` with `ToolTextEditor20250728Param`, and code execution pairs `OfCodeExecutionTool20260120` with `CodeExecutionTool20260120Param`. Web search and code execution run on the server, while your application handles bash and text editor calls. The four entries form a slice of `anthropic.ToolUnionParam`.

```go
tools := []anthropic.ToolUnionParam{
    {OfCodeExecutionTool20260120: &anthropic.CodeExecutionTool20260120Param{}},
    {OfTextEditor20250728: &anthropic.ToolTextEditor20250728Param{}},
    {OfBashTool20250124: &anthropic.ToolBash20250124Param{}},
    {OfWebSearchTool20260318: &anthropic.WebSearchTool20260318Param{}},
}
```